# Decision Guide: Keeping Image-Heavy Claude API Requests Under 32 MB

A zoom tool returns a magnified crop each time Claude asks for a closer look at part of an image. In the Claude Cookbook version, shown with claude-fable-5, every call crops the requested region from the full-resolution original and scales it up to the largest size the image budget permits. Each result is therefore a large image, and those results accumulate in the conversation. The Claude API limits a request to 32 MB, which makes the way images travel a real choice.

**Should zoomed crops be PNG?** Avoid it for detailed material. Just a few full-budget PNG crops of a dense chart can carry a request past 32 MB.

**Should they be JPEG?** This is the cookbook's choice for crops. Its Python helper saves JPEG at quality 92 with chroma subsampling turned off, because 4:2:0 subsampling halves color detail and can smear 1–2 pixel colored chart lines in a magnified crop:

```python
image.save(
    buffer, format=format, **({"quality": 92, "subsampling": 0} if format == "JPEG" else {})
)
```

**What about conversations that collect many large images?** Use the Files API, which keeps request payloads small no matter how long the history grows.

**Build it or copy it?** The cookbook's zoom cell contains both the tool schema and the implementation and depends on no other cell. Its only requirements are Pillow and the anthropic SDK, which it uses for the `ImageBlockParam`, `TextBlockParam` and `ToolParam` type annotations from `anthropic.types`.